Thinking blocks hold Claude's reasoning from earlier turns, and the Claude API can drop one from a request when a different account produced it and that account is no longer in good standing. The drop is not an error: the request still goes through. What changes is the answer, which the model writes without the dropped block's reasoning. The rule covers requests to Claude Fable and Claude Mythos models, Claude Opus 5.6, 5.5, and 5, Claude Sonnet 5.6 and 5.5, and Claude Haiku 5.5.